**Q: I'm new to the Zoom Video SDK on Windows. Where does the cloud recording logic actually plug into my app?**

In the Windows Video SDK cloud recording example from the partner-built Zoom plugin (in the anthropics/knowledge-work-plugins repository), it plugs into the delegate, the class that receives the SDK's callbacks. The example defines `MyDelegate`, which inherits publicly from `IZoomVideoSDKDelegate`. Its constructor takes an `IZoomVideoSDK*` and uses it to create a `RecordingManager`, the example's own wrapper class around the recording calls. The delegate keeps that object as a private member so its callback overrides can use it.

```cpp
class MyDelegate : public IZoomVideoSDKDelegate {
private:
    RecordingManager* m_recordingManager;

public:
    MyDelegate(IZoomVideoSDK* sdk) {
        m_recordingManager = new RecordingManager(sdk);
    }
    // ... other callbacks
};
```